Taking over the user's screen, mouse, and keyboard was how Claude's computer use worked until September 2, 2026. On that date Anthropic announced Background mode, a beta in which Claude uses Mac apps while the person carries on in a different window. The older behavior, where Claude occupies the display and both input devices, is now called Full control mode.